No error appears in the logs of a 3D-print farm's operations agent, yet its pause-printer tool has vanished. The agent runs on `claude-opus-5-6`, and the tool was added mid-chat by a `role: "system"` message. The app's storage layer saves only the fields it recognizes, and it trimmed the summary object before replaying it.

What got trimmed was `tool_changes`. In compaction on the Claude API (beta, `compact-2026-09-04`), the compaction block records mid-conversation tool changes in that field when the request carries the `inline-tools-2026-09-15` beta header. Return the block unmodified, with the same header, and the API applies those changes on each request that includes it.

Without the field, the API accepts the block and applies nothing, which explains the silence. Store the block whole. For blocks already stripped, state the tool change again in a `role: "system"` message directly after the next `user` message.